Aiko manages engineering tools for a mid-sized game studio and wants to know whether her organization can try the gateway that lets coding sessions use internal services without holding their keys. The self-hosted Agent Proxy for Claude Code is in beta, announced December 18, 2026, and it comes with conditions she can check one by one. Her organization must be an eligible Team or Enterprise organization. It must run Claude Code on self-hosted runners. It also needs Claude Tag set up, because the proxy requires it. A studio that does not use self-hosted runners, or that has not set up Claude Tag, does not yet meet the conditions. If Aiko's organization qualifies, the way to begin is to follow Anthropic's setup docs for the proxy.